A tech lead wants to save her team some typing, so she commits a plugin's setup answers to the repository's `.claude/settings.json`. Teammates clone the project, and the values have no effect. Moving them to `.claude/settings.local.json` changes nothing.

The key she used, `pluginConfigs`, holds the non-sensitive answers to a plugin's `userConfig` dialog. In Claude Code it has user or managed scope and is unset by default. Entries in project and local settings are ignored on purpose: Claude Code substitutes these values into plugin hook, MCP, and LSP configurations, and a cloned repository must not be able to supply them.

Two routes work. Each teammate can fill in the plugin's dialog, which writes the key to `~/.claude/settings.json`, or the organization can deploy `pluginConfigs` in managed settings.